**The Models list (`inferenceModels`) for Claude Models on Google Cloud (Anthropic managed)**

**Models**, written as `inferenceModels` in a configuration, is the model list in Claude Desktop on 3P. For Claude Models on Google Cloud (Anthropic managed), the Claude API operated by Anthropic and billed through Google Cloud, it needs at least one full model ID when **Credential kind** is **Interactive sign-in** or **Cloud vendor profile**. That covers in-app Google sign-in, gcloud sign-in and a credentials file. The helper script method doesn't require the list. IDs match those on the Claude API, for example `claude-sonnet-5-5`.